How long an MCP header value may be, how large all MCP headers may be together, and how many custom headers a request may carry are questions left to the deployment. Only the service operator can determine the right figure, RFC 9110 sets no header size limits for HTTP, and headers belong to HTTP alone. For those reasons the omission of a specification-level limit was deliberate in SEP-2243, the Streamable HTTP header standardization proposal created 2026-02-04. HTTP infrastructure commonly enforces separate caps regardless. Anything changed after the SEP became Final is recorded in the current MCP specification.